Estimating a rewrite at six weeks, the lead developer of a hotel housekeeping scheduler assumed that nothing in the team's multiagent prototype would survive the move to real workloads. Much of the design does.

The prototype follows Anthropic's orchestration mode example, a Python script for the Claude API using `claude-opus-5-6`. Four of its patterns carry over unchanged:

- mode reminders, the mid-conversation system messages (on supported models and platforms) that announce, refresh and end the mode
- standing consent in the tool description, which tells the model to run a workflow for substantive tasks without asking while the mode is on
- journaling of subagent runs
- the verification wave, a second round of subagents that tries to refute the first results

Only the execution substrate around them must become more robust. The estimate should cover sandboxing for the unsandboxed bash tool, sandboxed orchestration scripts, a durable journal store and a session-wide subagent cap.